**Why Claude Code reads before it edits**

Before changing a file or an interface, an agent needs to know what is already there. Claude Code therefore spends tool calls on understanding existing code ahead of any edit, and Computer Use takes the same approach with the web applications it tests. The Claude Academy course "Claude with Amazon Bedrock" calls this shared habit "observe first, then act".